**Q: We connected our gateway in Claude Tag, but Claude acts as if it isn't there. Should I start digging into token validation?**

Not yet. Two checks that have nothing to do with federation come first. For any connection made through Claude Tag's **Federated agent access** page (a gateway, AWS role, Google Cloud identity, or authorization server), confirm that the connection applies to the channel where you're testing. For a gateway there is an extra requirement: the scope's custom instructions need to name the gateway's address, because that is how Claude knows the gateway exists. Once both are confirmed, and you've tested in a new thread, move on to console messages, the errors Claude reports, and your own logs.